Some time ago, a cloud administrator at a logistics company chose a region for the Claude 5.5 models on Google Cloud's Agent Platform. Her developers are now updating Claude Code, and she asks whether the newer models need a region of their own or will follow her earlier choice.

They follow it by default. Claude Code 2.1.354, which added Opus 5.6 and Sonnet 5.6, changed the 5.6 models on Google Cloud's Agent Platform to use the region set for 5.5. If that region lacks the 5.6 models, 5.5 stays in use.

That default applies unless one of two environment variables is set. `VERTEX_REGION_CLAUDE_5_6_OPUS` is the one for Opus 5.6, and `VERTEX_REGION_CLAUDE_5_6_SONNET` is the one for Sonnet 5.6. She sets these if she wants the 5.6 models somewhere other than the 5.5 region.